Coverage that spans asset types, with funds and equities named and more implied by the phrase "and beyond," is what Morningstar says its clients can explore from Claude. The company also says that its global analyst teams contribute forward-looking insights that enhance this coverage. Clients reach both through the connector called Morningstar Credit Analytics, listed in the Claude marketplace.